The "[Retiring] Intuit QuickBooks" connector for Claude has two named replacements, depending on who is using it. Users who want to keep working with QuickBooks in Claude are told to connect the connector called "Intuit QuickBooks". Accountants are pointed to a different one, "Intuit Accountant Suite [Beta]". The retiring connector will stop working in January 2027, according to its listing.